`Anthropic Ferry.Times v2` is what a developer on an island ferry app typed as the identifier for her timetable-formatting instructions, matching how she labels folders for other vendors.

For an Agent Skill, that identifier is the `name` field in the YAML frontmatter of `SKILL.md`, and it has strict character rules. It must contain only lowercase letters, numbers, and hyphens, in the style of `your-skill-name`. It also cannot contain the reserved words `anthropic` or `claude`.

Her label fails on the capital letters, the spaces, the period, and the vendor word. Lowercasing it to `anthropic-ferry-times-v2` fixes the characters but keeps a reserved word, and swapping in `claude` would be just as invalid. Dropping the word resolves it:

```markdown
---
name: ferry-times-v2
description: Formats ferry timetables by route and season. Use when the user asks for sailing times.
---
```